**Skills API on Claude: what goes in `anthropic-beta`?**

*My agent config lists skills, and Managed Agents is beta, so I figure the Skills API wants a flag as well. Which one?*

None. The Claude Skills API has left beta, so Skills API requests work with no beta header at all. Managed Agents, where `skills` is a field on the saved agent configuration, is still in beta and uses `managed-agents-2026-04-01` on calls such as `POST /v1/agents`. That requirement belongs to the Managed Agents endpoints and doesn't extend to Skills API requests.

Older examples may send `skills-2025-10-02`. A request with that value still works, but it receives the old beta response shapes, so leave it out of new code.